One acceptance covers both a company's own use of Enterprise Frontier Safeguards (EFS) and use by its customers on Claude Platform. It happens at portal.anthropic.com, the Verification Portal, and it starts a run of setup steps to follow up to the handoff to the Claude Console. The right card sits under **Programs** and is labeled **Enterprise Frontier Safeguards**; any other terms card concerns different terms.